# Annotated shell session: staging inputs for the round 3 analyzer

In eval hill-climbing on a Claude-powered app, an analyzer subagent reads failures and proposes the next change. It may see only the *train* split. This session, run from the flow directory with `bash` and `jq`, stages round 2's train traces in a scratch directory.

```bash
mkdir -p /tmp/analyzer_r3
for id in $(jq -r '.train_ids[]' _state.json); do
  cp v2/traces/"${id}"_rep*.json /tmp/analyzer_r3/
done
```

**Why copy anything?** The runner writes a trace for every case it runs, held-out ones included. Handing over `v2/traces/` whole would expose transcripts from outside train.

**How the filter works.** Traces follow the pattern `vN/traces/<id>_rep<k>.json`, and the train ids live in `_state.json.train_ids`. Listing the exact matching paths is an equally valid alternative to copying. Either way, tell the analyzer to read nothing else under `traces/`.

**Score files still to add.** Two more files go in, each cut down to its train rows:

- `results.jsonl`, which holds every metric's score per case.
- `trajectory/scores.tsv`, which shows how each case has moved over all prior rounds.

**Context that completes the handoff.** Files alone do not tell the analyzer what to aim for. Its instructions also carry the current version of the artifact being iterated on (a system prompt, for instance), the agreed scope with its off-limits list, and the metric this round targets. Had this been round 1, the target would be the goal agreed at the outset together with the guardrail metrics that have to hold.